Claude Mythos Preview, with the Claude API model ID `claude-mythos-preview`, is deprecated, and its retirement date is still to be announced. Its successor is Claude Mythos 5.2. A request for "mythos preview" therefore resolves to `claude-mythos-5-2` rather than to the preview ID. The successor model is available to verified organizations only.